Claude Security launch offer credits are spent before a Claude Enterprise organization's committed spend or usage credits, and they are separate from any prepaid usage credits. Once the promotional credits are used up, or the offer ends on December 31, 2026, usage of Claude Security is charged at direct token cost. Claude Security is Anthropic's codebase vulnerability scanner, available in beta on Enterprise plans.